**Seeing and adjusting request settings in the Ruby tool runner**

*With the Anthropic Ruby SDK's beta tool runner, how do I find out which settings produced the response I'm looking at? And can I raise the token limit for the following request?*

`#params` does both jobs. It returns the runner's current parameters, so inspecting it shows the request parameters that led to the current response. Modifying it customizes the next request:

```ruby
runner.each_message do |message|
  puts runner.params

  runner.params.update(max_tokens: 9999)
end
```

Two parameters are exceptions. The runner from `client.beta.messages.tool_runner` keeps its conversation in a message thread by default, and `system_` and `tools` cannot change during a run unless you pass `thread: false`.